A spend-governance posture in Claude Enterprise is an organization's answer to three questions: where the defaults sit, how often spend is reviewed, and what happens before a spend cap moves. It is a matter of judgment and not a pick from a list of options. Two calls make it up. The first is how often to review, and the second is whether any group's spend needs its own review on top of the organization's.